**I've always just asked for "a summary of the incident and the cause." Why would I word a postmortem request in Claude Cowork any differently?**

Three wording changes each fix a specific weakness in that request.

Ask Claude to reconstruct the sequence of events with timestamps instead of summarizing. The timeline is then built from evidence and not from memory.

Request the root cause and the contributing factors as separate items. That forces a real causal chain in place of a single scapegoat line.

State the tone you want, for instance "Be blameless: describe what the system did, not who made a mistake." The language then stays on system behavior, and the document survives review.